**Is there a Claude plugin that can tell me whether an email address is any good?**

MailProbe is one such plugin, listed in the Claude marketplace. Its listing says that it verifies email addresses in real time from your assistant, so the check happens while you are working with Claude. The listing names what the verification covers: deliverability, meaning whether the address can receive mail; disposable addresses, which are throwaway ones; role addresses, which belong to a function instead of one person; and typo fixes. In the listing's own words: "Verify email addresses in real time from your assistant: deliverability, disposable and role addresses, typo fixes." The marketplace page for MailProbe has an Add to Claude button.